**Q: As a sanity check, I want my Python script to upload a PDF for Claude and then fetch it back to compare the bytes. Which calls do I need?**

Only the first half is possible. With the Python SDK, the upload to the Claude Files API looks like this:

```python
uploaded = client.files.upload(
    file=("document.pdf", open("/path/to/document.pdf", "rb"), "application/pdf"),
)
file_id = uploaded.id
print(file_id)
```

The call returns a file object. Its `id` is the value that later API calls take as `file_id`. The round trip fails because a file you upload has `downloadable` set to `false`. Downloads work only for files that skills or the code execution tool created. For a lighter check, the file object also reports `filename`, `mime_type` and `size_bytes`, which you can compare with your local copy.